**What is Steadybit, and why does it show up in the Claude marketplace?**

Steadybit is a reliability and chaos engineering platform. It appears in the Claude marketplace because it offers a connector there, an integration that gives Claude a set of tools for working with the platform. The stated purpose of the Steadybit connector is finding reliability risks in your systems, and it does that through chaos experiments, which are runs that inject faults into systems on purpose. The connector covers three stages of that work: designing the experiments, running them, and analyzing them afterward.